**Measuring an SLO's uptime over a period in Datadog**

Uptime for a Datadog service level objective (SLO) across a chosen window is requested with two bounds in Unix seconds, `from_ts` and `to_ts`, plus the `target` and `apply_correction` params. To locate the SLO first, a faceted search takes `query` and pages with `page[size]` and `page[number]`. Status corrections have their own call. The datadog-api skill in Anthropic's claude-tag-plugins repository maps these jobs, in the order search, corrections, uptime, to:

```
GET /api/v1/slo/search
GET /api/v1/slo/{id}/corrections
GET /api/v1/slo/{id}/history
```